**`ElicitationResult` input fields in Claude Code**

A Claude Code `ElicitationResult` hook runs after a user responds to an MCP server's request for input (an elicitation). Its JSON input holds the common fields, such as `session_id`, `transcript_path`, `cwd` and `hook_event_name`, plus `mcp_server_name` and `action`. The fields `mode`, `elicitation_id` and `content` are optional.

```json
{
  "session_id": "abc123",
  "transcript_path": "/Users/.../.claude/projects/.../00893aaf-19fa-41d2-8238-13269b9b3ca0.jsonl",
  "cwd": "/Users/...",
  "hook_event_name": "ElicitationResult",
  "mcp_server_name": "my-mcp-server",
  "action": "accept",
  "content": { "username": "alice" },
  "mode": "form"
}
```